About 90 days is a common lifetime for a Zoom refresh token in some user-based flows, but it is not a fixed figure, since the lifetime can vary. An app should treat it as something that can change, detect expiry through runtime errors, and keep a re-authorization fallback ready. This advice appears in zoom-oauth, the authentication reference skill of the partner-built Zoom plugin in the anthropics/knowledge-work-plugins repository.